**Q: Claude Code, Claude Agent SDK, Claude Managed Agents: I keep mixing these up. Which one is for what?**

All three are higher-level Anthropic products that provide the agent loop, tool execution, and runtime, but they serve different needs. Claude Code is an agentic coding tool: you delegate coding tasks to Claude. The Claude Agent SDK is for building your own agents, and those agents run in a process that you operate. Claude Managed Agents runs agents in Anthropic's managed infrastructure. Pick Claude Code when the goal is handing off coding work. When choosing between the other two, ask where the agent should run: your own process points to the Agent SDK, and Anthropic's infrastructure points to Managed Agents.